**Top-level channel messages and Claude Tag sessions**

*I get that every Slack thread has its own session. But Claude also works in our channel outside of threads. Which thread's session is that using?*

None of them. In Claude Tag, a session is the unit of work behind one conversation, and each thread binds to one persistent session. A channel where Claude works at the top level, outside threads, also carries one session for the channel itself. That channel session is separate from every thread's session. So a channel like yours has one session for the top-level work, plus one for each thread in which Claude is working.